A founder of a small software company keeps her customers' organizations and sign-in settings in an identity platform, and she would like to handle them by typing ordinary sentences instead of working through admin screens. She wants to know whether something official exists and whether it reaches the platform the same way her admin screens do.

The WorkOS connector, listed in the Claude marketplace, answers both questions. It is the official connector from WorkOS, an enterprise-identity platform, and it lets a person manage a WorkOS workspace from Claude in plain language. It is backed by the same API that powers the WorkOS Dashboard. To get it, she opens the WorkOS listing in the Claude marketplace and selects "Add to Claude". After that she can describe what she wants done in her workspace in her own words.